Uncompressed PCM audio in Zoom RTMS corresponds to payload type 1, named `L16`. For compressed audio there are three codecs to choose from: `G711` with value 2, `G722` with value 3 and `OPUS` with value 4. These four audio codecs occupy values 1 through 4 of the `MEDIA_PAYLOAD_TYPE` enum, as the Zoom plugin's `rtms` skill in the anthropics/knowledge-work-plugins repository documents it.